**Q: Give me a couple of names. Which existing plugins should I study before laying out my own Claude Code plugin?**

Look at `feature-dev` and `code-review`. Both are Anthropic plugins, and each is a complete example of how a Claude Code plugin is laid out. You'll find them in the `claude-plugins-official` repository on GitHub, at https://github.com/anthropics/claude-plugins-official/tree/main/plugins.

While reading them, keep the layout rules in mind. The manifest, `plugin.json`, names the plugin and belongs in the `.claude-plugin/` folder. Components go under the plugin's own root directory: skills in `skills/`, agents in `agents/`, hooks in `hooks/hooks.json`, and MCP configuration in `.mcp.json`. Plugins can hold any mix of components, so your plugin doesn't need every one of those locations.